The chart in Claude Enterprise's "Blocked by a spend limit" section, found in Organization settings > Usage on usage-based plans, shows time at limit per active seat this month. It covers all members as well as power users, defined as the top 10% by spend. The current month is plotted against prior months, with a forecast of where it is headed. The chart also calls out which group or limit type accounts for the most time at limit, so admins can see where their most engaged users may need more headroom.